Halfway through a coding workshop, a mentor's screen stopped showing to the group although he never pressed stop, and his button still read "Stop sharing". Chen, who builds the workshop tool, needs to catch that moment and explain it.

The Zoom Video SDK for Web fires `passively-stop-share` when the local user is forced to stop screen sharing. The payload itself is a `PassiveStopShareReason` value that gives the cause. Examples include `'PrivilegeChange'` and `'AnotherShareStarted'`, and these are not the only possible reasons.

```typescript
client.on('passively-stop-share', (payload: PassiveStopShareReason) => {});

// Reasons: 'PrivilegeChange', 'AnotherShareStarted', etc.
```

Chen resets the share button whenever the event arrives, writes a specific message for each of those two reasons, and keeps a general message for any other value.